**Q: Five sessions per arm is a small sample. Can I trust the claim that mid-session cache-breaking changes cost more than making them after compaction?**

The gap came with a confidence interval that excludes zero. In Anthropic's August 24, 2026 triage-agent test on Claude Sonnet 5 with the 5-minute cache, switching effort and adding a tool mid-session cost $0.23 USD per session in prompt cache re-writes. Those sessions cost $0.20 USD more than sessions making the same changes on the first request after compaction, with a 95% confidence interval of $0.11 to $0.29 USD.

One outlier was kept in. A mid-session run cost only $0.82 USD because the model mis-called the search tool after compaction and got empty results. Without it, that arm averages $0.98 USD instead of $0.95 USD.